**Does it matter whose API key I use when replaying captured traffic to debug preserved thinking?**

It does. Use a key from the organization that produced the capture. On the Claude API, replaying a conversation captured under a different organization still results in its `thinking` blocks being dropped, but that drop is not diagnosed. It also teaches you nothing about the harness (the code that builds and resends the conversation), because it isn't evidence that the harness edited the history. A contractor debugging a client's agent, for example, should run the replay with a key from the client's organization before drawing any conclusion from the drop count.